**Whose credentials does a Claude Tag routine use? I figured it ran as whoever created it.**

Routines run with the channel's credentials. The **Created by** field that Owners see in a routine's **View details** dialog on the Activity page names the member who set it up, but the credentials come from the channel.

For that reason, the list of a channel's scheduled jobs and watches is also the permission picture for that standing work. Anyone in the channel can get the list by asking:

```text
@Claude what triggers do you have set up in this channel?
```

Read each item as work that runs with the channel's credentials. If one shouldn't be running, anyone in the channel can ask Claude to disable it.